**Question: I've always treated the Review runs setting as the final word on when Claude reviews a PR. A teammate says a policy file can change that. True?**

Your teammate is right. **Review runs** is the per-repository setting in Claude Code Review that chooses when pull requests get reviewed, but a Claude Approvals policy file in the repository can change the outcome in two directions. Reviews can start that the **Review runs** setting wouldn't start, and automatic reviews can stop.

If a review appears that the setting doesn't explain, or automatic reviews stop arriving, check whether the repository has a Claude Approvals policy file.